`CLAUDE_HEALTHCARE_DATA` is the environment variable that redirects where the documents server of the anthropics/healthcare plugin keeps its data. The contracts `verify` skill says to use it for throwaway runs and to point it at a scratch parent directory, since the server appends `documents/` to whatever path it is given. The skill states the rule behind this plainly: tests are never to be driven against the live database at `~/.claude/data/healthcare/documents/data.sqlite`.